**Q: Silly question maybe, but what should my alerts tool do on a quiet day when a state has zero alerts? And some alerts come back with fields missing. Do I fail the call?**

Neither case is a failure in the Rust weather server from the Model Context Protocol (MCP) tutorial (revision 2026-07-28, `rmcp` crate). Its `get_alerts` tool treats an empty result as a success: the text is "No active alerts for this state." and the structured content (the JSON matching the tool's output schema) is an empty array.

Missing fields get defaults through `unwrap_or_else`:

```rust
event: props.event.unwrap_or_else(|| "Unknown".into()),
description: props
    .description
    .unwrap_or_else(|| "No description available".into()),
```

Area and severity also default to "Unknown", and instructions default to "No specific instructions provided". `CallToolResult::error` is used when the request to the weather service fails.